The `tools` array of an agent in Claude Managed Agents (beta) holds at most 256 entries. Each MCP server tool wrapped as a custom tool takes one entry of its own. The built-in toolset, declared with type `agent_toolset_20260401`, takes one more entry. An agent that declares the built-in toolset and 40 wrapped tools, for instance, uses 41 entries.